# Onboarding Note: How We Wrap Claude Session Calls in Our Own Spans (TypeScript)

Welcome to the team. Our backend talks to Claude through the Anthropic TypeScript SDK, and we follow it with OpenTelemetry. A span records one unit of work, and spans nest to form a trace. This note explains the pattern you will see around our session calls.

We want three layers in each trace. Our span is the outermost, the SDK's span is inside it, and the Claude API's span is inside the SDK's. You get that arrangement by calling the SDK while one of our spans is active.

Here is the pattern, in which `client` is an `Anthropic` client and `session` already exists. The method lives under `client.beta`, so it is part of the SDK's beta surface.

```typescript
import { trace } from "@opentelemetry/api";

const tracer = trace.getTracer("my-service");

await tracer.startActiveSpan("summarize_issues", async (span) => {
  try {
    await client.beta.sessions.events.send(session.id, {
      events: [{ type: "user.message", content: [{ type: "text", text: "Summarize the open issues" }] }],
    });
  } finally {
    span.end();
  }
});
```

Please keep three details when you copy it. The tracer comes from `trace.getTracer`, with the name `"my-service"` here. The `events.send` call is awaited within the `startActiveSpan` callback, so it runs inside `summarize_issues`. And `span.end()` belongs in `finally`, where it runs whether the send succeeds or throws.

The nesting depends on a line in our startup code, which runs alongside the tracer provider and propagator registrations:

```typescript
import { context } from "@opentelemetry/api";
import { AsyncLocalStorageContextManager } from "@opentelemetry/context-async-hooks";

context.setGlobalContextManager(new AsyncLocalStorageContextManager());
```

This context manager is the component that lets SDK spans become children of ours, so leave it in place when you edit startup.